Repositories on a GitHub Enterprise host are named with the host in front when they go into a Claude Tag Bundle's write access list. Repositories on github.com take no such prefix, because `github.com` is never a value for that position, and they use `owner/repo` or `owner/*`. In the beta Claude Tag API for Claude Enterprise organizations, the prefixed forms are `host/owner/repo` and `host/owner/*`.